**Q: What happens when Auto mode in Claude in Chrome blocks something? Does the whole task die?**

A block doesn't end the task. In "Automatically approve" (Auto) mode, Claude reviews each action for safety and automatically blocks any it determines to be unsafe. When that happens, Claude either looks for a safer way to finish the task or pauses and asks you directly.

Repeated blocks change how the session runs. If Claude keeps running into them, it switches back to asking for your permission for each step. So if you chose Auto and are suddenly being prompted at every step, a series of blocked actions can be the reason.